**Finding "Domain memberships" in Claude Console**

"Domain memberships" is available in Claude Console as well as in Claude, and it presents information about verified domains and their usage across Claude organizations. In Console, start at the Identity and access section, located at platform.claude.com/settings/identity, then click "Domain memberships" in the Domains section. A Console organization does not get a parent organization (the entity that stores SSO settings, at whose level domains are verified) automatically. It gains the Identity and access page after merging into a Team or Enterprise parent organization, or after Sales creates one for it.